# How to build a tool runner in the Claude C# SDK

The tool runner is a beta helper that runs your tools when Claude calls them and handles the request/response cycle. These steps set it up in C#.

1. Import `Anthropic.Helpers.Beta` and `Anthropic.Models.Beta.Messages`. Alias `MessageCreateParams` and `InputSchema` to their beta versions, and alias `Model` to `Anthropic.Models.Messages.Model`.
2. Create a `BetaRunnableTool`. It needs a `Name`, a `Definition` of type `BetaTool`, and a `Run` delegate. The code below gives the outer object and the inner `BetaTool` the same name.
3. Write the JSON schema yourself, as an `InputSchema` whose `Properties` map names to `JsonElement` values.
4. Inside `Run`, read arguments from `toolUse.Input` and return the text.
5. Hand the tools to `ToolRunner` as its second argument, then loop with `await foreach`.

```csharp
using System.Text.Json;
using Anthropic;
using Anthropic.Helpers.Beta;
using Anthropic.Models.Beta.Messages;
using MessageCreateParams = Anthropic.Models.Beta.Messages.MessageCreateParams;
using InputSchema = Anthropic.Models.Beta.Messages.InputSchema;
using Model = Anthropic.Models.Messages.Model;

var client = new AnthropicClient();

var getWeatherTool = new BetaRunnableTool
{
    Name = "get_weather",
    Definition = new BetaTool
    {
        Name = "get_weather",
        Description = "Get the current weather in a given location.",
        InputSchema = new InputSchema
        {
            Properties = new Dictionary<string, JsonElement>
            {
                ["location"] = JsonSerializer.SerializeToElement(
                    new { type = "string", description = "The city and state, e.g. San Francisco, CA" }
                ),
            },
            Required = ["location"],
        },
    },
    Run = (toolUse, _) =>
    {
        var location = toolUse.Input["location"].GetString();
        return Task.FromResult<BetaToolResultBlockParamContent>(
            $"Weather in {location}: 20°C, sunny"
        );
    },
};

var runner = client.Beta.Messages.ToolRunner(
    new MessageCreateParams
    {
        Model = Model.ClaudeOpus5_6,
        MaxTokens = 1024,
        Messages = [new BetaUserMessageParam { Content = "What's the weather like in Paris?" }],
    },
    [getWeatherTool]
);

await foreach (var message in runner)
{
    Console.WriteLine(message);
}
```

Each message that the runner produces is printed as the loop advances.